`[runner:orchestrator] ok session=` and `[runner:orchestrator] nack session=` are orchestrator log lines in a Claude Code self-hosted environment (public beta, Team and Enterprise plans). An `ok` line means the `spawn-runner` hook exited 0. A `nack` line means the orchestrator is reporting a failed spawn request to Anthropic. Both print the `CLAUDE_RUNNER_SPAWN_REASON` value after `reason=`, or `reason=-` when the variable was unset. To review a session's earlier requests, search every orchestrator replica's log for `session=` and the session's `CLAUDE_RUNNER_SESSION_UUID`; the `session_...` ID is the wrong key. The spawn reason requires Claude Code v2.1.318 or later on the orchestrator.